**Question:** Isn't there a bug in the Claude Cookbook's embedding-based tool search? It claims to use cosine similarity, but I see only a dot product and no division by the vector lengths.

**Answer:** That is intentional. The Python recipe "Tool search with embeddings" (November 24, 2025) scores every tool against the query in one NumPy call:

```python
similarities = np.dot(tool_embeddings, query_embedding)
```

Here `tool_embeddings` holds one vector per tool definition, and `query_embedding` is the vector for the search phrase. Both come from SentenceTransformer's `all-MiniLM-L6-v2` model. SentenceTransformer returns normalized embeddings, so the dot product equals cosine similarity, the measure of how close two vectors are in meaning. No separate normalization step is needed. The shortcut depends on that condition: it holds because the vectors are already normalized.